**How to register, train and cluster with totalVI**

totalVI models the RNA and surface protein measurements of CITE-seq data together. These steps follow the scvi-tools skill in Anthropic's Bio-Research plugin, whose workflow imports `scvi`, `scanpy` as `sc`, `mudata` as `md`, `numpy` and `pandas`. They assume an AnnData object `adata` with raw RNA counts in the `counts` layer and raw protein counts under the `obsm` key `protein_expression`.

1. Register the object. `layer` names the RNA counts, `protein_expression_obsm_key` names the protein matrix, and `batch_key` is optional.

```python
scvi.model.TOTALVI.setup_anndata(
    adata,
    layer="counts",
    protein_expression_obsm_key="protein_expression",
    batch_key="batch"  # Optional
)
```

2. Create the model with `n_latent=20`. The latent distribution is `"normal"`, with `"ln"` as the alternative, which the skill labels log-normal.

```python
model = scvi.model.TOTALVI(adata, n_latent=20, latent_distribution="normal")
```

3. Train for at most 200 epochs with early stopping and a batch size of 128, then check training by plotting the `elbo_train` history.

```python
model.train(max_epochs=200, early_stopping=True, batch_size=128)
model.history['elbo_train'].plot()
```

4. Extract the joint RNA-protein latent space and store it under `X_totalVI`. Neighbors are computed on that representation, followed by UMAP and by Leiden clustering at resolution 1.0.

```python
adata.obsm["X_totalVI"] = model.get_latent_representation()
sc.pp.neighbors(adata, use_rep="X_totalVI")
sc.tl.umap(adata)
sc.tl.leiden(adata, resolution=1.0)
```

To view the result, the skill colors the UMAP by cluster and by batch with `sc.pl.umap(adata, color=['leiden', 'batch'])`.